A language-learning company calls the Claude API directly and is building a curriculum generator in which a fast model consults a smarter one for planning. The team hasn't chosen between the Messages API and Claude Managed Agents, and asks whether the choice narrows its models.

It doesn't. The advisor tool, which lets an executor model consult an advisor model mid-generation, is in beta on both APIs with the same model list on the Claude API:

- **Fable:** Claude Fable 5.2, 5.1 and 5
- **Mythos:** Claude Mythos 5.2, 5.1, 5 and Mythos Preview
- **Opus:** Claude Opus 5.6, 5.5, 5, 4.8, 4.7 and 4.6
- **Sonnet:** Claude Sonnet 5.6, 5.5, 5 and 4.6
- **Haiku:** Claude Haiku 5.5 and 4.5

Setup is what differs. The Messages API uses an `advisor_20260301` entry in `tools`, while Managed Agents uses `advisor` in the agent's `multiagent` block.